`SpendLimitDeleteResponse` is the object returned when a spend limit is deleted through the Claude API's beta Spend Limits API. Its `type` is `"spend_limit_deleted"`, and its `spend_limit_id` string is the ID of the deleted limit. A further string field, `id`, always carries the same value as `spend_limit_id`, but it is deprecated and `spend_limit_id` should be used instead.

```
SpendLimitDeleteResponse
  type: "spend_limit_deleted"
  spend_limit_id: string
  id: string   (deprecated)
```